Legacy ZDR, short for legacy zero data retention, doesn't cover Claude Fable 5.2 or Claude Mythos 5.2 by default. Neither model is available under it unless Anthropic expressly authorizes an exception. The two models require 30-day data retention, and each of them is a Covered Model. The rule is identical for both, so switching between them doesn't change the retention requirement.